**We already operate our own telemetry pipeline. I was told the audit data from Claude's Microsoft 365 add-ins can't be sent to infrastructure we run. Is that right?**

You were told wrong. Admins of Claude for M365, the Claude-powered add-ins for Excel, PowerPoint, Word, and Outlook, can configure a custom OpenTelemetry collector. Doing so routes the audit trail to a collector that you operate yourself. The setup relies on configuration keys, and Anthropic provides those keys along with a span reference in its guide "Configure a custom OpenTelemetry collector". This is part of the enterprise admin setup for Claude for M365.